**Prerequisites checklist for scripting Claude in Slack**

*Q: Starting a Python script against the Claude Tag API. Is it GA? What do I need?*

It isn't generally available. The Claude Tag API, which changes how Claude works in Slack channels and workspaces, is in beta under the beta header `experimental-claude-tag-2026-10-21`. Two other conditions apply. Your organization has to be a Claude Enterprise organization, because the API is available to no other kind. Your requests also need an Enterprise Admin API key.

Put that key in the `ANTHROPIC_API_KEY` environment variable, which is where the SDK samples expect it. The Python client is then created without arguments:

```python
import anthropic

client = anthropic.Anthropic()
```

The Slack channel and workspace calls sit under `client.beta.organization.claude_tag`.